**Q: Claude sorted my desktop into its own categories, but that's not how I think about my work. Am I stuck with them?**

No. Continue the same conversation in Claude Desktop and describe your own logic, and Claude will restructure the folders to match. You might organize by client, by date or by project phase instead of the default categories. You can also rework a single folder, as in this follow-up for code projects:

```
Actually, split the Projects folder by language — Python projects in one folder, JavaScript in another, and everything else in misc.
```

Keep the desktop app open while Claude makes the changes, since that is how it reaches your files.